**Running one Claude model on two platforms means tracking two schedules**

An application that calls Claude Opus 4.5, a deprecated model, through both the Claude API and Amazon Bedrock may face two different retirement dates. The Claude API has its schedule, while the operator of a partner-run platform sets deprecation and retirement timing for that platform, and the two need not match. For the Bedrock side, look up the model's current retirement date on Amazon Bedrock's model lifecycle page.